To reconcile positions, trades and cash, an investment firm needs outside records to match. One design has an agent run on a schedule and collect files from custodians, exchanges, administrators and prime brokers, or on-chain balances, while the matching itself is done by code. Anthropic describes this design as the middle-office reconciliation use case in its guide "The AI Investment Firm".